Priya manages the AI budget at an engineering firm, and finance plans spending by calendar month. She wants everyone's token allowance in Claude Desktop to start fresh on the 1st.

Claude Desktop v20.24353.0 (2027-01-05) added a setting for third-party (3P) deployments that does this: `inferenceTokenWindowPeriod`. With the value `monthly`, every user's token count restarts on the first of each calendar month, in UTC. The setting doesn't work alone, so Priya also sets `inferenceMaxTokensPerWindow` and `inferenceTokenWindowHours`, with the hours at 720 for devices on older versions.

Two warnings came with the release. Linux devices had to be updated before any new setting was deployed. And `inferenceTokenWindowPeriod` was not yet to be added to a Claude apps gateway's configuration, because the gateway then didn't start.